**Our Claude-based spam filter scores high on accuracy in the eval, so we're done, right?** The test set mixes spam with legitimate messages.

Not on accuracy alone. When an eval set contains both positive cases (spam that should be caught) and negative cases (messages that should pass), use the confusion-matrix metrics:

- **Precision:** of the messages flagged, the share that really were spam.
- **Recall:** of the actual spam, the share that was flagged.
- **Specificity:** of the legitimate messages, the share that was correctly let through.

Accuracy merges both kinds of mistake into one number, so it doesn't tell you whether the app is missing spam or blocking good mail. Reporting precision, recall and specificity for the Claude app keeps those failure types apart.